**Q: So with the Zoom Video SDK on Windows, my app has to manage video subscriptions itself, from the SDK's callbacks. Have I understood that correctly?**

Yes. The Windows Video SDK skill in the partner-built Zoom plugin marks this as critical: video subscription must be event-driven and manual. It assigns a job to each of four callbacks on the SDK delegate:

1. `onSessionJoin`: subscribe to your own video.
2. `onUserJoin`: subscribe to new remote users.
3. `onUserVideoStatusChanged`: re-subscribe when a user's video turns on or off.
4. `onUserLeave`: unsubscribe and clean up.

The third one matters for troubleshooting, since the skill's advice for a failing video subscription is to subscribe in `onUserVideoStatusChanged`. These callbacks also depend on a Windows message pump, without which they never fire.